Teachers use a lesson-planning app on the Claude API to generate anything from one worksheet to a full semester's curriculum. The developer tried the eval's grader, the code that turns an output into a score, only on worksheets. On semester plans it reads the opening pages, cuts the rest, and reports the final units as missing.

A grader has to handle the longest output that a model might plausibly produce. Truncating, timing out or crashing on that output is a defect in the grader, and it says nothing about the quality of the plan.

The check is direct: take a full semester plan, or build one of that size, and run it through the grader. Confirm that the whole text is read, that grading finishes in time, and that nothing crashes. If a crash still occurs during a run, record that row as `status: error` instead of a model failure.